Diego, a backend developer at a logistics startup, has been told to build an AI system that carries out tasks on its own. He has read abstract explanations of agents but has never studied a working one, and he doesn't know where to begin.

Two applications built by Anthropic make good starting points. Claude Code is an agentic coding assistant that runs in the terminal, and Computer Use is a set of tools that lets Claude interact with a desktop environment. Both are useful tools in their own right, and both are real-world examples of AI agents in action. Diego can set up Claude Code and try it on a small sample project, explore Computer Use next, and then examine what makes the two succeed as agents. Understanding how they work gives him a foundation for building his own.